The Zoom plugin, kept under `partner-built/zoom-plugin` in Anthropic's knowledge-work-plugins GitHub repository, includes a troubleshooting guide for the Zoom Meeting SDK for Web. The guide opens with a five-step quick diagnostic workflow. A developer first checks the browser console for errors, then verifies that the signature is valid and not expired. The third step is checking the COOP/COEP headers (`Cross-Origin-Opener-Policy` and `Cross-Origin-Embedder-Policy`) for HD features, and the fourth is verifying that the SDK version is supported. The last step is to test in Chrome or Edge first, since the guide calls those browsers the most compatible.